`BetaToolRunner`, the Go SDK's beta tool runner for the Claude API, runs the handlers for one turn concurrently. A handler is the function that executes a tool call. This matters for approval gates, the checks placed in a handler to allow or deny a call before any work: several handlers from the same turn may invoke the gate at once, so it must be safe to call in parallel.